In a TypeScript home-brewing assistant, a module-level variable called `currentModel` gets flipped by hand whenever Claude declines and a backup model answers. The developer wants follow-up questions to stay on that backup.

The Claude SDK's client-side refusal fallback middleware (beta) has an object for this job. The middleware, `betaRefusalFallbackMiddleware()`, retries beta Create a Message calls that end with `stop_reason: "refusal"` on a list of fallback entries. `BetaFallbackState` records the position of the entry that took over, and any request sharing that state starts at that entry.

```typescript
const state = new BetaFallbackState();
```

Pass it on each call with the `fallbackState` request option. If the state is omitted, every request begins at the model originally requested. The TypeScript SDK then logs one warning, as do Python, C#, Java, PHP, and Ruby. Go is the only SDK that logs nothing.